The report directory of the ci-review skill, in the Claude Security plugin for Claude Code, is made and named with the absolute path `<reports>/CLAUDE-SECURITY-<ts>`. Here `<reports>` is the folder given as `reports` in the probe file `.git/claude-security-probe.json`, and it replaces the recipes' start folder. The report's prose follows a different rule. Because the GitHub Action job shows that prose to people, in the review or on the job summary, it contains no absolute path of the machine and names each file from the repository root.